Where does a script find the version ID for a plugin archive download? The Plugins API for Claude Enterprise organizations gives three places to look. Reading the plugin yields two of them: `served_version_id`, the version members are served, and `latest_version_id`, the newest version. The third is a version lookup that accepts the literal `latest` and returns the version object with its `id`: `GET /v1/organizations/plugins/{plugin_id}/versions/latest`.